**`platform` and `workspace`: the origin claims of a grant**

`platform` has the value `managed_agents` in a Claude Managed Agents workload authorization grant, and `workspace` gives the ID of the workspace that the session runs in. Anthropic sets both claims in the grant, a short-lived JWT sent to an authorization server's token endpoint (beta, available by request). A sample grant includes:

```json
{
  "workspace": "wrkspc_01JwQvzr7rXLA5AGx3HKfFUJ",
  "platform": "managed_agents"
}
```